**Questions and answers about the Zoho Sign MCP connector for Claude**

*Which tools does the connector expose?*

Four tools are listed for Zoho Sign in the Claude marketplace. A tool here is a named operation that the connector makes available to an AI assistant. The names are:

```
ZohoMCP_executeTool
ZohoMCP_getFeatures
ZohoMCP_getSchema
ZohoMCP_listTools
```

*Can it run signing workflows automatically?*

Its marketplace listing says that it can, with a condition: automating signing workflows depends on the connector holding the required permissions. Monitoring the status of documents falls under the same condition, so someone planning to rely on either ability needs those permissions in place.

*What can it do with signature requests?*

The listing states that the connector can create them, send them, track them and manage them. It names the same set of actions for documents and for templates.

*How does a person give it instructions?*

Natural language is the interface. The Zoho Sign MCP Server, as the listing describes it, allows AI assistants to handle electronic signatures and document signing workflows from requests written in everyday words.

*Where is it found?*

Zoho Sign has its own entry in the Claude marketplace, and that entry offers an "Add to Claude" link for adding the connector to Claude.